**If I just describe what I want, will the right Sales plugin skill kick in, or must I type a command?**

Describing it works. Skills in Anthropic's Sales plugin, from the anthropics/knowledge-work-plugins repository, run when your request matches them. A request such as "Write my forecast for this quarter" is handled by the `forecast` skill without naming it.

You can also run a skill directly by name, putting the `/sales:` prefix in front of it. For example, this runs the skill that summarizes a call:

```
/sales:call-summary
```

Either route is valid: a matching request in plain words, or the prefixed skill name.